**Archive Workspace (Claude API)**

Archive Workspace is the Claude API endpoint that archives a Workspace in an organization. It uses the HTTP method POST, and its path ends in `/archive`:

```
POST /v1/organizations/workspaces/{workspace_id}/archive
```

The `{workspace_id}` placeholder is replaced with the ID of the Workspace being archived. When the call succeeds, the Claude API answers with a Workspace object.